**Q: I assumed our `mcp__*` wildcard in `disabledBuiltinTools` would catch Claude's memory too, but it's still on. Meanwhile a sister team says memory vanished after an update, and they never meant to disable it. What's going on?**

Both cases come from how Claude Desktop on third-party (3P) matches entries. Only `mcp__memory` or `mcp__memory__*` turns memory off. A wider pattern such as `mcp__*` doesn't, so add one of those two exact entries.

The other team may have listed one of the two entries to block an MCP server named `memory`, since each entry also does that. Because Claude Desktop 19.9903.0 or later reads the same entry as the memory-off setting, memory turns off when a device updates. The notes remain on the device.